**Which product's data am I actually reading when I call the Compliance API's project or transcript endpoints?**

You're reading Claude Enterprise data, and only that. The limit covers all of the content endpoints in Anthropic's Compliance API: chats, files, projects, project attachments, local session transcripts (sessions on users' machines), and remote session transcripts (sessions in the cloud). The Activity Feed at `/v1/compliance/activities` has a different scope. It surfaces administrative and resource events across the whole organization. When you plan an integration, treat the two separately: the feed gives you organization-wide events, while retrievable content is confined to Claude Enterprise.